An interior designer's mood-board app deployed everything needed for people to join while adding its connector in Claude. A week later, users who add it from the Connectors Directory still see no offer to use their Claude account, and the developer keeps searching the server code for a bug.

A finished implementation doesn't make the offer appear. It is the **Continue with Claude** dialog box, part of signing in with Claude, a beta service, and it stays off for a listing until two things happen: you test it with your listing, and you ask Anthropic to turn it on.

Until then, the developer can check the flow on a test server by connecting it as a custom connector and adding `&idp_hint=claude` to the authorization endpoint's URL. Once the dialog box is on, a click on **Continue with Claude** adds that parameter. Some people never see the box, so keep your login page working.